**Do I have to instantiate SDK classes to mark a Claude system prompt as cacheable in Ruby, or will ordinary hashes do?**

Ordinary hashes are fine, because the Anthropic Ruby SDK accepts them through its `OrHash` type alias. For prompt caching, give `system_:` an array of text blocks and set `cache_control` on the last block of that array. With a single block, that block carries the marker:

```ruby
message = client.messages.create(
  model: :"claude-opus-5-6",
  max_tokens: 16000,
  system_: [
    { type: "text", text: long_system_prompt, cache_control: { type: "ephemeral" } }
  ],
  messages: [{ role: "user", content: "Summarize the key points" }]
)
```

Note the underscore in `system_:`, which keeps the name from shadowing `Kernel#system`.